The localization playground is a debugging utility in Anthropic's computer use reference implementation. A developer uploads any image and asks the model to point at a target, and the predicted coordinates are rendered back on the image at both display and native resolution. Anthropic's May 13, 2026 guide calls it the fastest way to diagnose whether a click miss is a resize bug, a coordinate-scaling bug, or a genuine model error, and especially useful for reproducing a customer's report of bad clicks in isolation.

```
uvicorn localize.server:app --reload --port 8001
```